File checks depend largely on a member uploading something on claude.ai. In this Inference hooks beta for Claude Enterprise, content that arrives another way isn't checked, or isn't always checked, by the organization's AI security server. That covers files Claude fetches or sends through a connector, files it moves from a linked computer, text synced from a connected source such as Google Drive, files from Slack, Microsoft Teams, Discord or email, and meeting content.